**Q: We run a few programs and have a small team. How much detail about them does the grant-rfp-writer skill keep in our profile?**

It keeps specific, sourced detail. The organization profile used by grant-rfp-writer, a skill in Anthropic's Small Business plugin, records each program area together with the outcome data behind it: who is served, how many, over what period, and with what results. The skill's standard for that data is "Real numbers with real sources." For people, the profile lists key staff with their actual credentials, degrees, licenses and years of experience. Board composition is added where funders ask for it.